**Why does raising max_tokens give me a ValueError?**

*I bumped `max_tokens` way up on a normal, non-streaming `client.messages.create()` call in Python and got a `ValueError`. Did the API reject my number?*

The error comes from a guard in the Claude API Python SDK. When a non-streaming request has a large `max_tokens` and the SDK estimates that it will run longer than about 10 minutes, the SDK refuses the request and raises `ValueError`. The reason is that idle connections drop, and a non-streaming call that long is exposed to that.

Streaming avoids the guard: use `client.messages.stream()` or pass `stream=True` to `messages.create()`. Explicitly overriding `timeout` suppresses it too.